**Just clicked Connect on Gong in Claude Tag. How do I check it worked?**

Go to a channel where the Gong connector is on, start a new thread, and ask Claude what it can reach:

```text
@Claude what can you access from this channel?
```

Gong shows up in Claude's list once the connector is live. Run the check in a fresh thread, because new threads pick up the connector automatically, while a thread that already existed needs you to ask Claude to use Gong by name.